**Q: When automatic compaction first appeared in Claude Code, it was forced on with no way to switch it off, wasn't it?**

It had a toggle from the release that introduced it. Claude Code 0.2.47 added automatic conversation compaction, and users could toggle it with the /config command. The Claude Code changelog described the feature as "Automatic conversation compaction for infinite conversation length (toggle with /config)".

Compaction received further work in later versions: 1.0.8 improved the compacting UI, and 1.0.11 improved todo list handling during compaction.